Work moves from Xcode to the Claude Console and back when you prepare a Swift app to call Claude with no embedded key. The app target first gains the **App Attest** capability in **Signing & Capabilities**. A Console admin then opens `platform.claude.com/keys/app-integrations`, chooses **Create app integration**, and supplies a name, the workspace to bill, the Apple Developer Team ID and the bundle IDs. The new integration's **Overview** tab shows a `clid_...` value, which goes into `.appAttest(clientID:)` in the beta Claude for Foundation Models package.

```swift
let model = ClaudeLanguageModel(
  name: .opus5_5,
  auth: .appAttest(clientID: "clid_...")
)
```